**I'm new to the Zoom SDKs and want a GTK desktop app on Linux. Do I need some wrapper layer between my app and the SDK, like the C# apps have on Windows?**

You don't. In the Linux GTK architecture laid out by the partner-built Zoom plugin (anthropics/knowledge-work-plugins), the application is written in C++ with GTKmm, the C++ wrapper for GTK, and it makes direct C++ calls to the native Zoom SDK library, `libvideosdk.so`. The application side has three parts. GTK widgets such as `Gtk::Window` and `Gtk::Box` build the interface, Glib signals handle events, and SDL2 renders the video. The C++/CLI wrapper layer appears only in the plugin's Windows design, where C# code has to reach the native C++ SDK.